**What 1.37.2-gke.1325000 does to sandboxes still on `v1alpha1`**

1.37.2-gke.1325000 is the first Google Kubernetes Engine (GKE) version without the Agent Sandbox add-on's `v1alpha1` API, and later versions lack it too. On these versions, no sandbox of self-hosted Claude Managed Agents starts without the move to `v1beta1`. The order of work differs from earlier GKE versions. If the cluster's stored CRD versions or a sandbox chart install's Helm manifest still shows `v1alpha1`, recover the cluster. Starting with the move is the wrong path here.